# How to support Claude Desktop on a host with `MaxSessions 1`

An SSH server allows a single session per connection when its `sshd_config` contains this line:

```
MaxSessions 1
```

Claude Desktop can still open SSH remote sessions, in which Claude Code runs on the host, but only through the device's OpenSSH client. The app's built-in SSH client doesn't work with this limit.

**1. Check the client on each device.** OpenSSH is the default client on macOS and Linux devices, which need Claude Desktop 3.1623.0 or later. Set Windows devices to use the OpenSSH client for every host.

**2. Tell users to expect more sign-ins.** Each connection or reconnection signs in at least twice. Every terminal tab adds at least one more sign-in, and so does every session in which the user runs commands that start with `!`.

**3. Adjust habits if the host asks for one-time codes.** Users are prompted at each sign-in for a connection or a terminal tab. Commands that start with `!` fail on such a host, so direct users to a terminal tab when they want to run a command.

**4. Leave one log line alone.** The SSH server's log can show `no more sessions`. The line is written when a macOS or Linux device detects the limit. It may appear repeatedly, and it calls for no action.

If you are free to change the server, raising the limit, for example to OpenSSH's default of 10, lets devices use the built-in client too.